**Can one bad comment really block the whole team on the Security posture page?**

It can. The Security posture page in claude.ai loads all of your organization's attestation comments together. If a single stored comment cannot be loaded, every member gets "This attestation may have a comment that couldn't be loaded." A reload might not end it, and the page does not indicate which comment is responsible.

The same message has a narrower cause as well: the page failed to load the comments for you. Then a reload can end the message, and another member might open the page without seeing it.

Begin with a reload, and don't clear attestations to hunt for the faulty comment. Clearing irreversibly deletes any comment on the attestation and might not end the message.